Gareth maintains the fleet at a games studio and is about to roll out a newer Claude Desktop on the studio's third-party (3P) deployment. The leads want a person to approve every pull request merge, and so far Gareth has relied on reminding people to watch for prompts.

Reminders won't help once the prompts disappear. From Claude Desktop 19.39161.1, a task in Auto mode lets a safety classifier decide on calls to built-in write tools, merges included, without a prompt. The dependable control is `toolPolicy` on the built-in server's `managedMcpServers` entry. Setting a tool to `"ask"` makes Claude ask the user before every call to it, in Auto mode as well. Timing matters: Gareth should set the merge tool to `"ask"` before devices update, so the rule is in place when the new behavior arrives.